**Code review: adding cache diagnostics to a streaming Python client**

This change tries to use cache diagnostics, the Claude API feature that reports where a prompt diverged from the previous request, with the Python SDK and `claude-opus-5-6`. `SYSTEM` is a fixed system prompt string, and `history` is the first exchange plus a new user message.

```python
r1 = client.beta.messages.create(
    model="claude-opus-5-6",
    max_tokens=1024,
    cache_control={"type": "ephemeral"},
    system=SYSTEM,
    messages=[{"role": "user", "content": "Summarize section 1."}],
)

with client.beta.messages.stream(
    model="claude-opus-5-6",
    max_tokens=1024,
    cache_control={"type": "ephemeral"},
    system=SYSTEM,
    messages=history,
    diagnostics={"previous_message_id": r1.id},
) as stream:
    for text in stream.text_stream:
        print(text, end="", flush=True)
    r2 = stream.get_final_message()

print(r2.diagnostics.cache_miss_reason.type)
```

**Blocking: the first call never opts in.** The API saves a fingerprint (its record for comparing requests) only when a request contains `diagnostics`. Nothing is stored for `r1`, so the second call has no fingerprint to be compared with. Add `diagnostics={"previous_message_id": None}` to the first call. A null value opts in when there is no earlier message. Every later turn should also send the object, each with the preceding response's `id`.

**Blocking: the last line assumes a reason always exists.** It fails in two valid cases. On a turn that referenced a previous response, `r2.diagnostics` is `None` when no divergence was detected, and `cache_miss_reason` is `None` while the comparison is still pending. Replace it with:

```python
diagnostics = r2.diagnostics
if diagnostics is None:
    print("No divergence detected.")
elif diagnostics.cache_miss_reason is None:
    print("Comparison still pending.")
else:
    print(f"cache_miss_reason: {diagnostics.cache_miss_reason.type}")
```

**Approved: the streaming part.** In a stream, the complete `diagnostics` field arrives on the `message_start` event. Consuming `stream.text_stream`, calling `stream.get_final_message()`, and reading `r2.diagnostics` is the right pattern.